**Q: I've spent years in clinical development. What does Anthropic say Claude does for trial protocols and regulatory submissions?**

Anthropic describes two workflows on its Claude for Life Science Teams page. For clinical trial protocols, it says Claude researches FDA guidances, analyzes comparable trials on ClinicalTrials.gov and generates structured protocol drafts. Those drafts are described as ready for review with biostatisticians and regulatory affairs. For regulatory affairs, Anthropic says Claude compiles structured submissions from clinical and preclinical data, with automatic cross-referencing against FDA guidance. It also says Claude flags gaps in the regulatory package before anything ships.